**Browser use doesn't absorb other tools' costs**

The browser use tool (`browser_toolset_20260801`) accounts only for its own tokens. A Messages API request may also declare the computer use tool, the bash tool, the text editor tool or tools that you define, and each of these brings a token cost of its own. A budget for such a request lists the browser toolset's overhead, about 6,600 input tokens with default members, as one line and counts each additional tool on a separate line.